**A connector that won't save because of its host list**

An admin adding a connector for Claude in Slack who enters `api.anthropic.com` as a destination host will be unable to save it. The same block applies to any host under `anthropic.com`, `claude.ai`, or `claude.com`. The entry to look for and remove is in **Allowed websites**, the Claude Tag connect form's list of hosts that a credential may be sent to.